Of the two routine credential changes on a Claude Platform MCP tunnel (research preview) running under Docker Compose, only one involves a restart. A rotated tunnel token calls for restarting the cloudflared container once `TUNNEL_TOKEN` has the new value. A renewed server certificate is picked up without any restart, whether the setup component's `renew-cert` command or `openssl` produced it. The proxy handles this itself by polling the path configured in `tls.cert_file` and reloading what it finds there.